To keep a Claude Cowork plugin portable, references to the plugin's own files should never be written as hardcoded absolute paths. A hook that runs a bundled script and an MCP config that points to a local server both need such a reference. The create-cowork-plugin skill, found in the cowork-plugin-management plugin of Anthropic's knowledge-work-plugins repository on GitHub, directs Claude to write all of these intra-plugin paths with the variable `${CLAUDE_PLUGIN_ROOT}`.